The BSD 3-Clause License in `src/internal/qs/LICENSE.md`, which accompanies the vendored (copied-in) query string code in anthropics/anthropic-sdk-typescript, ends with a disclaimer. It states that the copyright holders and contributors provide the software "AS IS". Any express or implied warranties are disclaimed, including but not limited to the implied warranties of merchantability and fitness for a particular purpose. The license also says that in no event shall the copyright holder or contributors be liable for direct, indirect, incidental, special, exemplary or consequential damages arising in any way out of use of the software, even if advised of the possibility of such damage.